# Reading the OpenSSL command for an MCP tunnel's "Your own CA" option

A Claude Enterprise MCP tunnel trusts a certificate authority (CA), and the tunnel stack's proxy presents a server certificate from it. With the "Your own CA" option, you create that CA with OpenSSL 3 and hand it to the stack's setup component. Run this in bash or zsh, in a new, empty directory:

```bash
(umask 077; openssl req -x509 -newkey ec -pkeyopt ec_paramgen_curve:secp384r1 \
  -pkeyopt ec_param_enc:named_curve -nodes -sha384 -days 1825 -keyout ca.key -out ca.crt \
  -config <(printf '%s\n' '[req]' prompt=no distinguished_name=dn x509_extensions=ca \
    '[dn]' 'CN=MCP Tunnel CA' '[ca]' basicConstraints=critical,CA:TRUE,pathlen:0 \
    keyUsage=critical,keyCertSign,cRLSign subjectKeyIdentifier=hash))
```

The key is an EC key on the `secp384r1` curve, the digest is SHA-384, and the common name is `MCP Tunnel CA`. Two files come out, `ca.key` and `ca.crt`. The value `-days 1825` gives the CA a life of 5 years, and you replace it more than 90 days before the end of that period.

This CA is for one tunnel only. Your company CA doesn't belong in the deployment, because the CA key is readable by anyone who can read the namespace's Secrets (Kubernetes) or `data/` (Docker Compose).

Next, add the CA to the tunnel with an Owner. For a Helm install, the setup component then receives it in two parts. The `certificates` block in `values.yaml` becomes:

```yaml
certificates:
  caSecret: tunnel-ca
```

The Secret with that name is created from the directory that holds the two files, shown here for an install named `mcp-tunnel`:

```bash
kubectl -n mcp-tunnel create secret generic tunnel-ca \
  --from-file=ca.crt --from-file=ca.key
```